A product designer has finished the screens for a museum's ticketing site in Figma, and the curators keep asking for something they can click through in a browser. She has no developer free to build it. Vercel's v0 takes her from design to working software: it turns a prompt, a screenshot or a Figma file into a working Next.js web app. She can hand v0 her Figma file, while a curator with only a screenshot or a written description could start from that. The first version needn't be the last. Vercel's Claude Marketplace listing says users can continue building the app with either v0 or Claude, so she can choose between the two for later changes.